**My front end has event-handling logic scattered across five components, and rendering a session's history is a mess. Any cleaner reference design?**

Look at the assistant-ui quickstart for Claude Managed Agents (beta), found in `managed-agents/assistant-ui` of `anthropics/claude-quickstarts`. The app is a spreadsheet analyst whose chat is assembled from assistant-ui primitives. It puts the conversion in one place: a single reducer takes the session event log and turns it into chat messages and tool cards.

That log consists of events, the messages exchanged between your application and the agent, such as user turns, tool results and status updates. The sample also uses sessions, which are running agent instances, as its thread list, while the transcript stays with the session on the server side.